**Where does a document physically end up after an Agent Skill makes it, and how does it reach my app?**

It is created and saved as a file inside the code execution container, the environment where the Skill's code runs. The Claude Messages API response includes a file reference with a file ID that points to it. Retrieving the document takes two steps: extract the file ID from the response, then download the file with the Files API. In the Python SDK, the second step looks like this, where `file_id` is the ID you extracted and `output_path` is your chosen destination:

```python
file_content = client.files.download(file_id=file_id)
file_content.write_to_file(output_path)
```

The ID sits in a `bash_code_execution_output` item within the response's `bash_code_execution_tool_result` block.